**A conversation about adding a second Claude model**

*Engineer:* I want to cut our agent's bill with an orchestrator. How is one built?

*Lead:* With multiagent orchestration in Claude Managed Agents. You configure an orchestrator agent and the subagents it can call, and every one of them gets its own model. A frontier model then hands subtasks to lower-cost workers. What does the work look like?

*Engineer:* Each step needs the answer from the step before, and a run fits in one context window.

*Lead:* Then expect little. For a single dependent chain, or work that fits one context and has no long cost tail, the orchestrator's model alone at lower effort won every case Anthropic measured. Those tests ran on earlier models, on the harder BrowseComp set and on DeepWideSearch.

*Engineer:* When did delegation win?

*Lead:* Twice: on work larger than one context window, and on routine work with a long cost tail, meaning a few tasks run far more expensive than the rest.

*Engineer:* Our support lookups might fit the second case.

*Lead:* Measure that one first, and measure accuracy along with cost. The result came from an easy slice of BrowseComp on earlier models, and it counted only the problems that the delegated configuration answered correctly in every run.

*Engineer:* What do I compare against?

*Lead:* Run each model tier across effort levels, not just the default, and plot score against spend. If the plot leaves a gap that effort can't close, add the multimodel strategy that fits and run the suite again. It has to beat the single model's whole curve.